"How do I even point the agent at the right recording?" asks a support lead whose team handles bug reports in long customer conversations. He does not want to teach his agent a new place to look.

With Subtext, a session replay product built for AI agents, the handoff is a link. According to its Claude marketplace listing, a user gives the agent a Subtext session link from wherever the agent already looks. The listing names four such places: a Sentry issue, a Linear ticket, a support thread, or a PR (pull request).

For this support lead, the support thread is the natural spot. When a thread carries a Subtext link to the customer's session, he hands that link to the agent, and the agent opens the real production session it points to.